**Is there one response format for approving and another for rejecting in Inference hooks, or is it the same shape?**

It's the same shape. With Inference hooks, available only to Claude Enterprise organizations, Anthropic calls your AI security server (an HTTPS service you run), and the server answers both outcomes with HTTP 200 and a JSON verdict. The required `action` field tells them apart. `"allow"` lets inference or the file proceed:

```json
{
  "action": "allow"
}
```

`"deny"` rejects inference or the file, and you can optionally add `deny_reason` and `reference_id`:

```json
{
  "action": "deny",
  "deny_reason": "This prompt appears to contain customer payment card data, which your organization's policy does not allow.",
  "reference_id": "scan_01HXPT4R9V"
}
```

The status code stays 200 in both cases, so only the body carries the decision.